Jonas is handing his MacBook down to his brother and wants Claude Duet off the machine. He worries that months of recipe-testing conversations will disappear with it.

Removing Claude Duet for Mac doesn't delete them, because chats stay in the user's Claude account. The removal takes three steps:

1. Log out of each account.
2. Quit the app.
3. Move the app from Applications to the Trash.

The first step applies to every account, so if Jonas has both a personal and a work account signed in, he logs out of both before quitting. Afterward he can reach the same chats with Claude Duet on his phone or on the web at claude.ai/duet.